An Asana AI Teammate is an agent that has its own Asana account, just like any other colleague. There are three ways to put it to work: assign it a task, @mention it in a comment, or trigger it through a workflow rule. According to Arnab Bose, Asana's Chief Product Officer, it operates within the same project structure, permissions and workflows that the team already uses.